**Why "3 open" does not mean every open NCR**

A manager reading "3 open" on a quality page will tend to take that number as the whole picture, though the page knows only the nonconformance reports (NCRs) processed by one plugin. The page also has firm limits: it holds references to NCRs instead of the documents, sends nothing to customers, gates no approval and is no system of record. To head off the misreading, the `ncr-writeup` skill of Claude for Manufacturing puts a banner on its Quality Register: "Tracks NCRs run through this plugin since [date]. Not your full quality library."